**Why `maxTokens: 1024` becomes `'maxTokens' => 1024`**

PHP code that needs the HTTP response of a Claude API request writes its parameters differently from an ordinary SDK call. Named arguments give way to one array, while the camelCase spelling stays, so `maxTokens: 1024` turns into `'maxTokens' => 1024`. Beta requests follow the same rule and put their beta list under the key `'betas'`. The calls that expect this form are those under the `->raw` accessor: `$client->messages->raw` and, for beta, `$client->beta->messages->raw`. There is no `withRawResponse()` to use as an alternative.